A weather tool has to reach an outside service, yet the container holding Claude's script may be blocked from network egress. Resolving that conflict takes a protocol that carries the tool call out of the sandbox and runs it there. When you host the sandbox yourself, you supply that protocol, and you manage the infrastructure together with the inter-process communication. This arrangement, with its security restrictions and its upkeep, is self-managed sandboxed execution, one way to implement programmatic tool calling on your own systems.